**Q: Does one `claude_artifact_exported` event equal one export?**

Not reliably. One export can record more than one activity, and some exports performed by an artifact's code are not recorded at all, so the event count can differ from the number of exports in either direction.

In the Compliance API activity feed (`GET /v1/compliance/activities`), `claude_artifact_exported` covers these actions:

- A person exported a Claude Docs document from its page on claude.ai.
- A person saved a file from an artifact's page.
- A person sent a Claude Docs, Sheets or Slides file to Google Drive.
- Claude, or an artifact's code, exported a document through the Claude Docs connector.